# Adding a Version to an Organization Plugin

Claude's Plugins API lets a Claude Enterprise organization manage the Plugins that it owns. When such a Plugin needs new content, the organization uploads a new version of it with the Create Plugin Version endpoint:

```
POST /v1/organizations/plugins/{plugin_id}/versions
```

The path parameter `plugin_id` identifies the Plugin being updated. Plugin IDs carry the prefix `plugin_`, as in `plugin_01JyHfbRkZvD1gW7oTqXc3Ne`. The request carries the files that make up the new version.

**Stored and served are separate ideas.** The served version is the one that organization members receive. An uploaded version normally takes over that role, with one exception: if the Plugin's served version has been pinned, the upload is stored and does not replace it. The response describes only the version that was stored, so finding out what members are getting means reading the Plugin itself afterward.

**The marketplace decides whether uploads are possible.** A Plugin in a `manual` marketplace takes uploads. A Plugin that is synchronized from a repository does not, because its versions come from that repository.

**Availability is limited.** The Plugins API is offered to Claude Enterprise organizations only. Claude Platform (Claude Console) organizations cannot use it, and neither can organizations that have HIPAA readiness enabled.

**The beta header is optional.** Create Plugin Version accepts `anthropic-beta: ce-plugins-2026-09-01` without requiring it. A request that omits that header has to send `anthropic-version`.